Marco builds a coding assistant on Claude Opus 4.6 (`claude-opus-4-6`). It runs tests through a tool, and he wants the model to reason about each failure report before making its next edit. His requests use extended thinking, which sets a fixed thinking budget with `budget_tokens`. He added the `interleaved-thinking-2025-05-14` beta, yet no reasoning follows the test output.

Nothing is wrong with how he sent it. That beta enables thinking after tool results on the models where interleaving works, but Claude Opus 4.6 ignores it. On this model, a request with extended thinking still gets its thinking once, at the start of the turn.

To get reasoning after tool results from Claude Opus 4.6 on the Claude API, Marco should switch from thinking type `"enabled"` with `budget_tokens` to adaptive thinking, thinking type `"adaptive"`.